An operations lead at a logistics firm wants her weekly shipment-notes cleanup to stay on standard capacity and not draw on priority capacity.

Anthropic offers different levels of service for Claude API requests, and the optional `service_tier` parameter determines whether a request uses priority capacity (if available) or standard capacity. On the beta Create a Message Batch endpoint (`POST /v1/messages/batches`), it sits inside each request's `params` and accepts exactly two values: `"auto"` and `"standard_only"`.

For the cleanup job, her developer adds this to every request:

```json
{"service_tier": "standard_only"}
```

The other value, `"auto"`, is the one for requests that should use priority capacity when it is available. Because the field belongs to `params`, it is set for each request individually.